Helen heads a security program and has a board meeting coming. The directors will ask whether fixes are getting faster and whether overall risk is trending down. Her data sits in the Conviso Platform, and she needs figures across time, since a single snapshot will not show a trend.

The Conviso MCP Server, a Claude marketplace plugin that exposes the Conviso Platform to MCP clients (applications that call an MCP server's tools), lists two metrics tools and one date tool:

```
get_mttr_over_time
get_overall_risk_score_history
get_today_date
```

`get_mttr_over_time` is named for MTTR, a common abbreviation for the average time taken to fix a problem, which matches the first question. `get_overall_risk_score_history` is named for the history of the overall risk score, which matches the second. `get_today_date` is the date tool. Helen adds the plugin with "Add to Claude" on its listing.